**Is `toolset_name` just informational metadata I can drop?**

*My serializer strips fields it doesn't recognize. Claude's browser calls arrive with `"toolset_name": "browser"`, and I've been ignoring it.*

Keep it, because the field goes both ways. With the Claude API's browser use tool (`browser_toolset_20260801`), every `tool_use` block Claude sends for a browser action carries `"toolset_name": "browser"`. When you handle the calls yourself, each `tool_result` you return in the next `user` message must echo the same field and value:

```json
"toolset_name": "browser"
```

The rule is per result. If Claude asks for `navigate` and then `read_page` in one turn, both results include it. Update the serializer so the field is read on the way in and written on the way out.